A community manager at a publisher, Jonas, wants swearing removed under news articles but only looked at by a moderator in the casual forum. His word list treats both places the same.

Scoped rules in the Claude Cookbook guide "Content policy enforcement with Claude" handle this. Claude extracts fields from the content, and a rule's `scope` limits where that rule applies, using context such as the surface or channel passed to the Python rule engine. In the guide's synthetic evaluation, profanity in news comments fired `1.2a_profanity_news_comments` and was blocked, while profanity in the forum fired `1.2b_profanity_forum` and was only flagged. Advertising worked the same way: a compliant wine ad was approved, and a wine ad in the email channel fired `5.2_no_alcohol_gambling_email` and was blocked. These example rules are made up and are not compliance guidance.